**Q: We expect a few people to withdraw consent after randomization but before they ever get a dose. Does the clinical-trial-protocol skill have an analysis set that leaves them out?**

It does: the Modified Intent-to-Treat (mITT) population, which Anthropic's clinical-trial-protocol skill (anthropics/life-sciences) includes if applicable. It consists of all randomized participants who received at least one dose of study intervention. Those who were randomized but never dosed are excluded, and consent withdrawal before dosing is the skill's own example.

The mITT population serves for supportive efficacy analysis, or as the primary efficacy population if the protocol specifies that. Making it primary requires a written rationale. The skill's sample justification reads, "Participants never dosed have no opportunity to benefit".